A single thing that a user wants done, as opposed to a single thing that an API happens to offer, is the right unit for an agent tool. The tool should hand back raw data, and its description should tell the agent when to use it while staying clear of what any other tool's description claims. That guidance is part of the tool-shipping checklist in the CONTRIBUTING-skills.md template from the anthropics/single-agent-loop-kit repository.